**Giving a Python MCP client its API key while keeping it secure**

A Python chatbot client for Model Context Protocol (MCP) servers needs an Anthropic API key, obtained from the Claude Console, and that key has to stay secure. The tutorial "Build an MCP client" stores it in a file named `.env` and adds that file to `.gitignore` with `echo ".env" >> .gitignore`. The file contains one line:

```
ANTHROPIC_API_KEY=your-api-key-goes-here
```

The program reads it into environment variables by calling `load_dotenv()`, a function imported from `dotenv` and provided by the `python-dotenv` package. After that call, the key is available under the name `ANTHROPIC_API_KEY`.